**Making a Claude Tag Bundle usable across Slack**

One attachment at the workspace level makes a Claude Tag Bundle usable in the Slack workspace and all of its channels, and a single channel can be the target instead. Two limits apply. Setup has to come first, because the attach call will not set a channel up. Group direct messages accept no Bundle and produce a 400 response. In Anthropic's beta Claude Tag API, the operation is Attach Bundle:

```
POST /v1/organizations/claude_tag/bundles/{bundle_id}/targets
```